A detection-rule authoring tool at a security vendor runs on Claude Mythos 5, and its developer is updating the price constants in an internal usage calculator ahead of a move to Claude Mythos 5.2.

All three constants go down. Claude Mythos 5.2 charges $8 USD per million input tokens, where Claude Mythos 5 charges $10. Output costs $40 per million tokens instead of $50. Prompt cache reads cost $0.20 per million tokens instead of $1.

For a month with 3 million input tokens, 1 million output tokens and 50 million cache reads, those lines add up to $130 on `claude-mythos-5` and $74 on `claude-mythos-5-2`. The calculator needs a separate cache-read price for each model. Claude Mythos 5.2 is available only to organizations verified through Anthropic's verification programs, such as the Cyber Verification Program, so the vendor confirms access first.